**What single instruction did Twilio's Michael Carpenter consider most important in his Claude Code project?**

It was a short set of collaboration guidelines that he wrote into the project's CLAUDE.md, the instruction file Claude Code loads each session, on day four of building the Feature Factory: "We are collaborators working together on technical problems. Communication should be direct, professional, and collegial. It's encouraged to push back with evidence when you disagree." Carpenter said he never revised the text and that it turned out to be the most important instruction in the entire project. Based on that experience, he recommends that others write their collaboration guidelines early.